A brand that wants to track its visibility, sentiment and share of voice across AI search engines, and to compare them to competitors, has a plugin described for that work in the Claude marketplace. The listing that makes this claim belongs to Peec AI. In the listing's words, the plugin lets a user "Monitor and analyze your brand's visibility across AI search engines."